**`offline_access` decides how to relink an active connection**

`offline_access` is the scope that gives a Linked billing connection a refresh token when the customer approves it, in Claude Platform OAuth (beta). While a connection is active, the way to link the customer again depends on that token. A connection that has a refresh token must be unlinked before the customer approves again, and this holds even if you lost the token.